**Self-hosted sandbox (Claude Managed Agents)**

A self-hosted sandbox is an environment in which a Claude Managed Agent executes its tools, running either on infrastructure the customer controls or with a managed sandbox provider. According to Anthropic, which announced the feature in public beta on May 19, 2026, this keeps code execution, sensitive files, packages, services and data within the enterprise perimeter, under the customer's security and runtime controls.